Pre-built workers for self-hosted Managed Agents sandboxes don't apply on Claude Models on Google Cloud (Anthropic managed), and neither do the steps for environment keys that self-hosted sandboxes use elsewhere. On this platform the developer writes the self-hosted worker. The `ant` CLI reflects the same limit, since its `ant beta:worker` command isn't supported when `ant` targets this platform.